Staff at an auction house review lot-description jobs on a screen with a "Load more" button. Each job is a Message Batch, an array of Claude requests submitted together. The button should appear only when more rows exist and should fetch them only when clicked.

A `for` loop over an Anthropic Python SDK list method would keep pulling pages by itself. The page object that the list call returns gives finer control:

- `.data` contains the current page's items.
- `.last_id` is the cursor, the marker for the next page.
- `.has_next_page()` reports whether another page follows.
- `.next_page_info()` gives the details used to fetch that page.
- `.get_next_page()` fetches it.

```python
first_page = await client.messages.batches.list(limit=20)

print(f"next page cursor: {first_page.last_id}")
for batch in first_page.data:
    print(batch.id)
```

The screen draws rows from `.data` and shows the button when `.has_next_page()` is true. Non-async code drops `await`.